**`managedSourcesBehavior`, `policyHelper`, and the locks**

`managedSourcesBehavior` has a merge opt-in that changes how Claude Code resolves the `allowManaged*Only` locks across managed settings sources. With it, every lock takes the strictest value found in any managed source, rather than some effects depending on the winning source. Fleets whose managed settings come from `policyHelper` follow a different rule: the helper's output is the only place Claude Code reads the locks from.

```json
{
  "managedSourcesBehavior": "merge"
}
```